**We use a Haiku model for drafts and Sonnet for edits. Can both pause and resume?**

*Hoping to turn on Resumable Messages across the pipeline without swapping models.*

That depends on the exact versions. Resumable Messages (beta header `resumption-2026-10-08`) supports one Haiku model, `claude-haiku-5-5`, and three Sonnet models. Compare your IDs with the full set of supported models:

| Family | Model IDs |
| --- | --- |
| Haiku | `claude-haiku-5-5` |
| Sonnet | `claude-sonnet-5`, `claude-sonnet-5-5`, `claude-sonnet-5-6` |
| Opus | `claude-opus-4-8`, `claude-opus-5`, `claude-opus-5-5`, `claude-opus-5-6` |
| Fable | `claude-fable-5`, `claude-fable-5-1`, `claude-fable-5-2` |
| Mythos | `claude-mythos-5`, `claude-mythos-5-1`, `claude-mythos-5-2` |

If your draft step runs `claude-haiku-5-5` and your edit step runs one of those three Sonnet IDs, both steps can use the feature with the models they have.